# Troubleshooting: the browser opened a URL it should have refused

**Product:** Claude's browser use tool, `browser_toolset_20260801`, with a Python executor (your code that runs Claude's browser calls).

## Symptom 1: a `file:` or `javascript:` URL loaded

**Cause.** The Claude API doesn't filter the URLs Claude opens, so it can't reject one on your behalf. Refusing `javascript:`, `file:`, `data:`, `chrome:`, and every other scheme besides `http` and `https` falls to the executor.

**Fix.** In the `navigate` handler, accept the history keywords first, default a missing scheme to `https://`, and then inspect the scheme with a URL parser instead of a string prefix.

```python
from urllib.parse import urlsplit

def normalize(url: str) -> str:
    if url in ("back", "forward", "reload"):
        return url
    if not urlsplit(url).scheme:
        url = "https://" + url
    if urlsplit(url).scheme not in ("http", "https"):
        raise ValueError("only http and https URLs are allowed")
    return url
```

Turn the exception into an error result, a `tool_result` with `is_error: true`.

## Symptom 2: an approved link ended on an unapproved host

**Cause.** The handler compared only the requested URL with the domain allowlist, and the site redirected.

**Fix.** Enforce the allowlist at the network layer, and have the `navigate` handler check it again after redirects.

## Symptom 3: an internal dashboard appeared in a screenshot

**Cause.** The browser can reach internal addresses.

**Fix.** Block loopback, link-local, and private ranges unless the task requires them. Move the browser and executor into a dedicated, minimally privileged container or virtual machine cut off from internal networks and sensitive filesystems, and isolate companion tools equally.

## Related gap

Member input bounds and output conventions are stated to Claude but unenforced by the API. Validate inputs, coordinates against the viewport included, and apply the conventions in the executor.